**Q: I can't find a `name` form field on the Claude endpoint for creating plugins. I want mine called `Release_Helper`. Where does that go?**

Create Plugin (`POST /v1/organizations/plugins`, in the Plugins API for Claude Enterprise organizations) takes the name from the manifest you upload, `.claude-plugin/plugin.json`. The manifest's `name` becomes the Plugin's `name`, and `display_name`, `description` and `manifest_version` come from the manifest too.

`Release_Helper` would be rejected, though. A `name` may use only lowercase letters (from any alphabet), digits, and hyphens, with a maximum of 64 characters. Uppercase letters, spaces, underscores, and other punctuation are not allowed. Something like `release-helper` satisfies the rules.